A new hire reading his team's agent deployment can't find any application code that runs shell commands or edits files for the agent. He wonders what does that work inside each container, and why the containers stop on their own.

His team deployed the Cloudflare Containers demo from anthropics/claude-quickstarts, which starts one container per managed-agent session. The answer is the container's entrypoint, a command of the `ant` CLI:

```
ENTRYPOINT ant beta:worker run
```

That command has three jobs. It serves the session's tools: `bash`, `read`, `write`, `edit`, `glob` and `grep`. It heartbeats the lease on the work item, the queued entry that was claimed for this session. And it exits 60 seconds after the session idles, which explains why the process ends without anyone stopping it.